Message Batches API requests to Claude can include any of the server tools, the tools that are executed through the platform's server-side agentic loop. None is excluded from batches. The full list is web search, web fetch, code execution, MCP connectors, advisor and tool search. A Message Batch is a group of Messages requests processed asynchronously, with each request handled independently, so an individual request in it can use code execution or web fetch just as a synchronous request can.